**`create_a_whiteboard_for_brainstorming`**

`create_a_whiteboard_for_brainstorming` is a tool on Zoom Whiteboard MCP, Zoom's MCP (Model Context Protocol) server for whiteboards. It creates a whiteboard from brainstorm inputs such as problems, ideas and next steps. The Zoom plugin, a partner-built Claude plugin in Anthropic's knowledge-work-plugins GitHub repository, lists it as available on the Whiteboard MCP surface and attaches a caution in its guide: validate the request schema before use.